**An older install sends a team down the wrong path**

Tom runs IT support for a small design agency. One colleague's Claude Code lists a claude.ai connector as needing authentication, she completes the connector's authorization flow, and it stays broken. Her install is older than v2.1.222.

The version is a clue. Before v2.1.222, when claude.ai rejected the token from a Claude Code login, Claude Code marked the connector as needing authentication. That label pointed users at the connector's authorization flow, even though completing the flow didn't resolve the state, because the rejected token was the login.

From v2.1.222, `/mcp` shows such a connector as `session token rejected`, with the detail `claude.ai rejected the session token. Run /login, then reconnect.` If this is her case, Tom should have her run `/login` to sign in again and then reconnect the connector from `/mcp`.